**All our AI usage goes through Amazon Bedrock. Does every analyst need a personal Claude login to use Claude for Excel?**

No. When an organization routes its AI traffic through a third-party platform, its admin can deploy the Claude for Excel add-in without individual Claude accounts. The platforms this applies to are Amazon Bedrock, Google Cloud Vertex AI, Microsoft Foundry, and an LLM gateway, so your Bedrock setup qualifies. This differs from installing the add-in yourself from Microsoft AppSource, where you sign in with your own Claude account. Your admin handles the third-party deployment, and Anthropic's guide "Use Claude for M365 with third-party platforms" describes it.